**The pushed authorization request as a restart point**

The pushed authorization request is where a Linked billing (beta) flow restarts when a timed-out code exchange left no connection. The sequence is this: the exchange at `auth.claude.com` times out, you resend the code, and the retry returns `invalid_grant`. Check next whether the customer is linked. If not, begin again from the pushed authorization request. If so, the connection exists, but you lack the connection ID and OAuth tokens that the lost response held and have to recover them.